**How do I keep Claude inference inside the United States, and what's the surcharge?**

The price is 1.1x standard, and the switch depends on where you call Claude. On the Claude API, with Claude 4.6 and later models, set the inference geography parameter:

```
inference_geo: "us"
```

In Claude in Microsoft Foundry, deployments hosted on Azure get the equivalent through the US Data Zone Standard deployment type, which keeps inference within the United States and carries the same 1.1x multiplier. If you set nothing on the Claude API, requests use global routing, the default, which is billed at standard pricing with no multiplier. Models earlier than Claude 4.6 don't support `inference_geo` and return a 400 error if you send it.